**Planning memo: adopting the context editing beta in a Python service**

*Proposal.* Our service will call the Claude API with the context editing beta enabled. A beta gives access to an experimental feature or new model capability before it joins the standard API, and a request opts in by naming it.

*Code change.* The call uses the Claude Python SDK's `client.beta` namespace and carries the name `context-management-2025-06-27`:

```python
client = Anthropic()

response = client.beta.messages.create(
    model="claude-opus-5-6",
    max_tokens=1024,
    messages=[{"role": "user", "content": "Hello, Claude"}],
    betas=["context-management-2025-06-27"],
)

print(response.content)
```

The SDK reads `betas` and sends the `anthropic-beta` header for us, so no header code is needed. Sister services in other languages would supply the name through `Betas` (C#, Go), `.addBeta()` (Java) or `.add_beta()` (Rust).

*Risks to accept before launch.*

1. The feature may receive breaking changes, with notice, so someone must own updating this call.
2. It may be deprecated or removed, so we should know how the service runs without it.
3. Its rate limits or pricing may differ, so capacity and cost estimates need a separate check.
4. It may not be available in all regions.

*Portability.* A beta keeps one name on every platform that accepts it, so we would never rename the string. Acceptance is a separate matter, because not every platform accepts every beta. Claude Platform on AWS, Claude Models on Google Cloud (Anthropic managed), Claude Models on Google Cloud (Google managed) and Claude in Microsoft Foundry all read beta names from the `anthropic-beta` header, as the Claude API does. Before any move, we confirm that the target platform accepts this particular beta.